**Which invoice will customer-owned storage show up on, Anthropic's or our cloud provider's?**

Your cloud provider's. Anthropic doesn't charge for customer-owned storage, the Enterprise Frontier Safeguards (EFS, in beta) feature that keeps workspace data in a bucket in your own cloud account. Because the bucket and its encryption key live in your account, whether on Amazon S3 or Google Cloud Storage, the provider bills you for their use. Expect charges for storage, reads, writes, and key operations, plus any applicable network transfer. When you estimate the cost, include all of those items, since the amount of data stored is only one of them.